**Hi! Git history looks truncated in sessions on our Claude Code self-hosted runner. How do I get the whole history when it clones?**

Fresh clones use a git fetch depth of `50` by default. Change it with `CLAUDE_RUNNER_FETCH_DEPTH`, a setting the runner reads from the environment only. For a complete fetch, use `full` or `0`:

```
CLAUDE_RUNNER_FETCH_DEPTH=full
```

If you only need more history, give a positive integer instead:

```
CLAUDE_RUNNER_FETCH_DEPTH=500
```

This depth is for fresh clones, meaning repositories that aren't already in the runner's workspace. Self-hosted environments are in public beta on Team and Enterprise plans.